**I've seen a Compliance API error about evaluating retention overrides end in "for this page" and also "for this session." Two separate problems?**

It is one condition, worded according to the endpoint. The local session list endpoint says:

```text
The local-sessions index cannot currently evaluate retention overrides for this page. Try again later.
```

The retrieve and messages endpoints substitute `for this session`. In both forms the 503 (type `overloaded_error`) means that a retention or data-handling setting applying to one or more of the requested sessions could not be evaluated yet. Local sessions are those that run on users' machines, and this condition depends on the data and settings of the organization that ran the session, not on load. It can persist for an extended period, so don't hold a paginated walk open while you wait for it.